**`/plugin install` with a git address**

`/plugin install` accepts a repository address in a Claude Code terminal session and installs a plugin straight from that git repository. Valid addresses are a GitHub `owner/repo`, an `https://` clone URL without a username, and a `git@` address. Type `/plugin install` yourself, then type or paste the address. Claude Code v2.1.337 or later is required. The install has no confirmation step, so clone the repository and read the plugin's source before running it.

```text
/plugin install your-org/deploy-helper
```